**Q: Claude apps gateway on ECS Fargate via Terraform: do the tasks get public IPs? How do they reach anything outside?**

They have no public IP. In the AWS Terraform module for the Claude apps gateway (`examples/gateway/aws/terraform` in anthropics/claude-code), the ECS tasks run in the private subnets you pass in. All of their outbound traffic goes through the NAT gateway, which covers calls to Bedrock, the identity provider (IdP), Secrets Manager, ECR and CloudWatch Logs. The module creates no network of its own, so a VPC with two or more private subnets in different Availability Zones and NAT egress is a prerequisite you provide.